**Does EFS with a customer's storage and key involve a workspace too?**

*We run a platform on Claude Platform, and one customer is bringing their own storage and encryption key for Enterprise Frontier Safeguards (EFS). My teammate says a workspace is involved as well. Is that right?*

Your teammate is right. Three things get configured for a customer-held setup: the bucket, the key, and a linked workspace, meaning one bound to a single customer's user profile.

Two cautions apply when you reuse an existing linked workspace. If the customer uses a key, send nothing through that workspace, test requests included, until the key is attached. EFS also can't be enabled on a workspace under Legacy zero data retention (Legacy ZDR); there you create a new linked workspace and move the customer's traffic over.